**Refusal features and Enterprise Frontier Safeguards through Google Cloud**

Streaming refusals and classifier refusals are both supported on Claude Models on Google Cloud (Anthropic managed), which is the Claude API run by Anthropic and accessed through a Google Cloud project. Three features grouped under classifier refusals are in beta: client-side fallback, server-side fallback and fallback credit. Enterprise Frontier Safeguards is available as a beta, and so are two items beneath it, Enterprise Frontier Safeguards for customer traffic and the Safety Cases API. Consult **Availability** on each feature's page to see which models it applies to.